**Miro connector: code widget tools**

The Miro connector for Claude includes five tools that share the prefix `code_widget_`. As named on its claude.com marketplace listing, they are:

```
code_widget_create
code_widget_delete
code_widget_get
code_widget_list_items
code_widget_update
```

With five entries, the code widget group is the largest by name prefix among the connector's 24 tools for working with Miro boards.